**The alert-coverage report in oncall-kit**

The alert-coverage report is drafted by Claude in Phase 1 (Mine) of the `oncall-setup` skill in Anthropic's oncall-kit repository. It grades a team's alerting against its past incidents using three signatures. Coverage gaps are incidents a human noticed with no alert firing, and they lead to a proposed new rule. Late alerts fired long after observable onset, and they lead to a tightened threshold or window backed by the onset evidence. Noise means rules that fired repeatedly with no incident, which leads to proposed retirement or a raised threshold. Every item carries provenance, and nothing is installed in this phase.